**Q: What goes at the back of a report built from the initiating-coverage template?**

Appendices and disclosures fill pages 35 and beyond. The equity research report template of the initiating-coverage skill, in Anthropic's anthropics/financial-services repository, lists four appendices:

- **Appendix A, Detailed Financial Model:** a reference to the Excel model.
- **Appendix B, Management Bios:** extended bios, if they are not included in the main text.
- **Appendix C, Product Detail:** additional product information, if needed.
- **Appendix D, Industry Data Sources:** a list of the sources used for the industry analysis.

The content of B and C is therefore conditional. The required disclosures come after Appendix D.